A quality engineer reviewing a pending job notices two tolerances that look thin: one cites no document at all, and the other cites a page but does not say how the value was read. She asks whether the two are treated alike.

The intake form contract of the claude-for-manufacturing plugin treats them differently. When a `specs` entry has no `source_ref`, the `quote-build` skill blocks that spec, because an unsourced tolerance is an inference rather than a requirement. When it has no `reading_basis`, the result only degrades: the tolerance is treated as unverified and listed for the estimator at Gate 3, the step 8 confirmation of design, tolerance reading and operation list. A complete entry from the contract's example carries both:

```yaml
- { characteristic: "flange thickness", nominal: "0.250 in", tolerance: "±0.005 in", reading_basis: general_note, source_ref: "4471-B-drawing.pdf:p2, view B, zone B2; general note 1" }
```